Enterprise Frontier Safeguards (EFS) is switched on one workspace at a time, and in a workspace that has it on, it applies to all requests. A company offering EFS to its Claude customers (in beta) can send many customers' traffic through one such workspace. Because of that sharing, each request includes a user profile ID, which points to the API record that lets Anthropic separate one customer's or application's requests from the rest.